**The reach of Share for Claude plugins**

**Share**, on Claude Team and Enterprise plans, delivers a plugin only to members of the organization that the sharer belongs to. It has no option that selects the whole organization at once. When everyone should be able to get the plugin, use **Publish to org** instead. Publishing puts the plugin in the organization's library, where an Owner decides who can find and install it.